**`ReadOnlyRoots` in Go, with its Python and TypeScript names**

`ReadOnlyRoots` (Python: `read_only_roots`; TypeScript: `readOnlyRoots`) lists directories under which the `write` and `edit` tools refuse paths. It is set on `AgentToolContext`, the execution context for tool calls that a self-hosted worker runs for Claude Managed Agents, which is in beta. The name promises less than a filesystem lock: the confinement is a file-tool guardrail rather than a sandbox, and the `bash` tool is not bound by the list.